# Memo for developers who extend Claude Code: live updates and a dependency floor

This memo concerns three groups: authors of MCP servers, authors of skills and users of the SDK that the Claude Code release notes cover. All three were affected by version 2.1.0 (January 7, 2026).

**MCP server authors.** MCP is the open standard through which a server offers tools, prompts and resources to Claude Code. The 2.1.0 release added support for MCP `list_changed` notifications. With them, a server could dynamically update its available tools, prompts and resources, and no reconnection was required. A server that adds a tool partway through a session can announce the change with this notification.

**Skill authors.** Skills received a comparable improvement called hot-reload. Any skill created or modified in either of these directories became usable immediately, without a session restart:

```text
~/.claude/skills
.claude/skills
```

The two features remove different interruptions. `list_changed` avoided reconnecting to an MCP server, and hot-reload avoided restarting the Claude Code session after a skill edit.

**SDK users.** The SDK's minimum peer dependency on the zod package changed to `^4.0.0`. A peer dependency is one that your own project supplies, so the zod version to check is the one in your project. This change was listed twice, first with 2.1.0 and again with 2.1.2 (January 9, 2026), with the same range both times.